Marta, a freelance web developer, hit her claude.ai usage limit halfway through a refactor in Claude Code. The bottom of the session now says Claude will pick the work up at 3:45pm, but she has changed her mind about the approach and doesn't want it to resume while she is at lunch.

What she sees is automatic continue: in interactive sessions signed in with a claude.ai subscription, Claude Code v2.1.234 or later waits for the limit to reset and then continues the task. She has three ways to cancel the wait:

- Press `Esc` at an empty prompt.
- Press `Ctrl+C`.
- Run `/rate-limit-options` and pick **Don't continue automatically**.

Claude Code confirms the cancellation with a line that starts `Automatic continue cancelled`. If Marta chooses `Esc`, the prompt has to be empty when she presses it.